A market-research assistant has a checkbox that lets users turn web search on or off mid-chat. Its developer sees that each click makes the next Claude API request more expensive, though part of the prompt still comes from cache.

The pattern follows from the three prompt caching tiers: tools, system and messages. One group of changes keeps the tools cache while invalidating both the system cache and the messages cache:

- editing the system prompt content
- changing `speed`
- toggling web search
- toggling citations

A checkbox click therefore preserves the cached tool definitions and loses the cached instructions and conversation. The same happens if the app rewrites its top-level `system` text or flips citations between turns. Deciding these settings at the start of a conversation and holding them steady avoids the repeated invalidation.